Whom do you ask when you want Claude to reach a private Model Context Protocol (MCP) server? That depends on the product. A Claude Enterprise organization goes to its Anthropic account team, since the feature is available there. Someone building on Claude Platform submits a request to join the research preview. What both are asking for is access to MCP tunnels, and anyone who needs the server in the two products has to get access for each one.